**Contributing to MCP authorization without attending calls**

Someone who cannot make a live meeting can still participate fully in Model Context Protocol (MCP) authorization work. Written, asynchronous discussion is valued equally with call attendance, and nobody is required to attend. The place to write is a topic thread: start a new one or join one already under way. Those threads live in the `#auth-ig` channel of the MCP Contributors Discord, the home of the MCP Authorization Interest Group.